A computer science student building a capstone project on Zoom has a client ID and a client secret, and she can't tell whether they belong in the body of the token request or somewhere else. In the Zoom plugin's Server-to-Server OAuth with Redis example, from Anthropic's knowledge-work-plugins repository, they go in a header. The request to `https://zoom.us/oauth/token` authenticates with `Authorization: Basic`, followed by the base64 encoding of the two values joined by a colon:

```javascript
'Authorization': `Basic ${Buffer.from(
  `${ZOOM_CLIENT_ID}:${ZOOM_CLIENT_SECRET}`
).toString('base64')}`
```

Both values come from `process.env`. The example's `getToken` function returns `response.data`, which contains three fields: `access_token`, `expires_in` and `scope`. She needs the first two for caching, because the example stores `access_token` in Redis and computes the key's lifetime from `expires_in`.